**Per-tool config overrides for the browser toolset**

Config overrides for browser tools in the Claude beta Messages API are kept tool by tool, each in its own object type. The pairs include:

- Overrides for `middle_click` go in `BetaBrowserMiddleClickConfig`.
- Those for `mouse_move` use `BetaBrowserMouseMoveConfig`.
- The `navigate` tool has `BetaBrowserNavigateConfig`.
- For `new_tab`, the type is `BetaBrowserNewTabConfig`.
- The overrides of `read_console` are held by `BetaBrowserReadConsoleConfig`.